**Q: I saw something called Darwinbox in the Claude marketplace. What does it let me do?**

The Darwinbox plugin connects Claude to the Darwinbox HR platform. Its Claude marketplace listing says you can apply for leave, track attendance, manage hiring and onboarding, file expenses and more in Darwinbox, all from Claude. These actions use your existing Darwinbox permissions, so the plugin works with whatever access your account already has. An employee might use it to request time off or file an expense, while someone in HR might use it to move a new hire through onboarding. The listing has an "Add to Claude" link for connecting it.